**Q: I'm new to batching with Claude. My requests include images and tool definitions, and I use caching. Is batch mode limited to plain text prompts?**

No. The Message Batches API processes Messages API requests asynchronously, and most Messages API features work inside a batch request, including vision, tools and caching. Your image inputs, tool definitions and caching can all come along. In the Java SDK, for example, the builder for `BatchCreateParams.Request.Params` (the parameters of one request in the batch) has `.addTool()`.

"Most" does leave some exceptions. A batch request can't set `stream`, `speed`, `fallbacks` or `max_tokens: 0`, and it can't use async tools, which means the wait tool or `status` on a `tool_result`.